Priya maintains a payments library on a Mac and worries that a shell command Claude runs might write somewhere outside her project or contact a server she never intended. She considered building a Docker image just for this, but Claude Code already ships with a feature for it: the sandboxed Bash tool. It relies on operating system primitives to limit the filesystem and network access of commands run through the Bash, PowerShell, and Monitor tools. She configures it with the `/sandbox` command.

Her teammate Tom works on a Windows laptop, and the sandboxed Bash tool does not support native Windows. He has two routes: run the Bash sandbox inside WSL2, or use a container or virtual machine to isolate Claude Code.